**How much does the Claude Java SDK's local schema check cover for constraint annotations? Trying to decide how far to trust it.**

It covers keywords and skips values. Calling `outputConfig(Class<T>)` validates the structured outputs schema derived from your class without sending a request, and that check confirms you haven't used an unsupported constraint keyword. The value given to a keyword isn't validated locally.

```java
@Schema(format = "date")
public String publicationDate;
```

In this Swagger annotation, `format` is the keyword and `"date"` is the value. Replace `"date"` with an unsupported format and the class might still pass local validation. The Claude API validates the JSON schema again when it receives the request, and the unsupported value can cause a remote error at that point.